The `@` import syntax in a Claude Code CLAUDE.md file handles paths with spaces through escaping: put a backslash before each space. This line loads a file from a folder named `Design Docs`:

```text
- API conventions @Design\ Docs/api-conventions.md
```

Quotes are not an alternative. A path wrapped in quotes isn't imported at all, whether or not it also has the backslashes.